# Briefing: When a Small Number Is Still Serious

**Subject:** severity guidance in the investigation checklists of the `incident-investigate` skill, claude-tag-oncall plugin (repository `anthropics/claude-tag-plugins`).

**Standing of this guidance.** Organizations name and divide their severity levels in different ways, so the checklists direct Claude first to the team's own levels in the oncall memory, the notes holding each team's oncall practices. Those levels are used in the team's words and take precedence. The generic points below serve only when the memory is silent or when Claude needs to make a case for a level.

**A low rate can be climbing.** The checklists state that "Trend beats level". Their illustration compares two incidents at the same 2%: one is flat, and the other doubles every ten minutes. A single current reading cannot tell them apart, so the last few points have to be examined.

**A small audience can hide high stakes.** Three kinds of risk rank high even when few users notice:

- data being lost, corrupted or exposed;
- payments taken or missed wrongly;
- anything with a safety or legal edge.

**Certainty words stay with the cause.** The skill's finding format has five words for certainty: confirmed, probable, possible, unlikely and ruled out. They describe how sure the investigation is about what caused the incident, and they are not applied to severity. An argument that a growing or data-damaging incident deserves a high level is made in the team's level names, while a word such as "probable" is attached only to the suspected cause.